**Q: The ADLC plugin only generates .agent files and leaves deployment and testing to other tools, right?**

No, its scope is wider than that. According to its listing in the Claude marketplace on claude.com, ADLC, short for Agentforce Agent Development Life Cycle, covers six activities for .agent files: author, discover, scaffold, deploy, test, and optimize. Authoring and scaffolding are only two items on that list. Deploying and testing are both named as part of what the plugin is for, along with discovering and optimizing. All six verbs in the listing apply to one kind of file, the .agent file.